Confidentiality level is an item in the intake interview of the matter-workspace skill, which belongs to the employment-legal plugin in Anthropic's claude-for-legal repository. When a user creates a matter with `/employment-legal:matter-workspace new <slug>`, the intake offers three levels:

```
standard | heightened | clean-team
```

The skill notes that the heightened level prompts extra care in cross-matter settings.